**Q: Since page 1 summarizes everything, I assume Anthropic's initiating-coverage template wants it drafted after the rest of the report. Correct?**

That's right. The usage notes in the initiating-coverage report template, part of the equity-research plugin in Anthropic's anthropics/financial-services repository, say to write the executive summary last, after the full analysis is complete, even though it appears on page 1.

Those notes also call page 1 the most important page of the report and say it must contain all key information. The required items are fast facts, a financial snapshot, three charts, a valuation summary, the thesis and the risks.